The `examples/` directory of anthropic-sdk-python, the repository of the Anthropic SDK for Python, holds files that can be freely edited or added to, since the SDK's code generator does not modify them. A new example goes in `examples/<your-example>.py` and uses this shebang, the line that names the program to run the script with:

```py
#!/usr/bin/env -S uv run python
```

It is then made executable and run against the API:

```sh
$ chmod +x examples/<your-example>.py
$ ./examples/<your-example>.py
```